**Q: Which quickstart should I read to see Managed Agents API features used directly, without a chat library in between?**

Read Managed Agents: Road Trip Planner in Anthropic's claude-quickstarts repository. It is a national-park road trip planner built directly on a Claude Managed Agents session, written in Next.js with no chat framework and no database. Four API features appear on one screen:

- token-by-token streaming with `event_deltas` on the session event stream
- vault credentials injected at a specific request location, using `injection_location`
- a per-session model override with `agent_with_overrides`
- a `multiagent` coordinator that hands its draft to a reviewer agent in a session thread